**Q: I have the API key from Claude's account in our issue tracker. Where does it go in Claude Tag, and will it only apply to the channel I'm testing in?**

Go to **Organization settings > Claude Tag** (`claude.ai/admin-settings/claude-tag`). Under **Claude's access**, select the **Claude's connectors** tab and click **Add**. Add a connector for the tool and paste the key.

It won't be limited to your test channel. The first credential you add for a service from the **Claude's connectors** tab is on in every workspace and channel as soon as you save it. If Claude should reach the tool from fewer places, check where the new connector applies before you save it.